**I heard that some of the material in Quantium's executive AI training comes from its own CEO's projects. Accurate?**

That's accurate. Justin Spratt, Executive, AI Partnerships at Quantium, told Anthropic that CEO Adam Driussi spent significant time building his own digital twin and a digital advisory board, and that this work forms some of the teaching material. The training is AI Executive Edge, Quantium's peer-to-peer GenAI masterclass for the C-suite, in which Quantium's leadership team runs in-person sessions with three hours of practical training for other CEOs and executives.